**We call Claude both through the Claude API and through Google Cloud. Can one retirement calendar and one model list cover both?**

Track them separately. Google sets the lifecycle dates for models served by Claude Models on Google Cloud (Google managed), and those dates can differ from the Claude API schedule. For a model's current retirement date there, check Google Cloud's "Anthropic Claude models on Agent Platform" page.

The model list also depends on location, because this offering provides different Claude models in different regions. That same Google Cloud page shows which models a region offers. You can also search "Claude" in Model Garden to get the regional answer.